**OAuth Client ID Metadata Document and OAuth Redirect (MCP Inspector)**

**OAuth Client ID Metadata Document** and **OAuth Redirect** are two entries in the Client Settings of the MCP Inspector web client. The first holds a URL that the Inspector uses as its client ID with authorization servers that support CIMD (Client ID Metadata Documents). The second sets the **Callback path**, the path the authorization server redirects back to. It is meant for a client registration that lists a path other than the default `/oauth/callback`. The redirect URI that results from the path is displayed beneath the field.